**Declaring a new metric in `_state.json`, and the steps around it**

`_state.json` lists a `/claude-api hillclimb` flow's metrics under `metrics`, and declaring a new one there is the second of four steps. They apply when a metric computed mid-loop in a scratch script changes which variant of the Claude-powered app would be picked:

1. Add the metric to the eval runner's grader so that every row carries it.
2. Declare it under `metrics` in `_state.json`.
3. Re-grade the existing variants in place, for an apples-to-apples comparison.
4. Rebuild the report and the status table.

The recommendation waits until all four are done.